# Troubleshooting: Reveal Tunnel Token responses (Claude Admin API, deprecated)

These entries cover `POST /v1/organizations/tunnels/{tunnel_id}/reveal_token`, the beta Admin API endpoint that returns an MCP tunnel's connection token. The endpoint is deprecated and will be removed after a migration window.

**The request fails with HTTP 403.**
Read `error.details.error_code` in the response body. The code specific to this endpoint is `sandbox_egress_restricted`, which arrives with status 403. The endpoint can also return the general HTTP errors that apply to any method, so check the code instead of assuming it from the status alone.

**Every call returns the same token.**
This is the expected behavior. Calling the endpoint does not issue a new credential. The value repeats across calls until the tunnel's token is rotated, meaning replaced with a new one.

**The repeated value looks like a cached copy.**
It is not one that Anthropic holds. The endpoint fetches the token live for each request, and Anthropic does not store the value.

**The `id` differs from the one recorded earlier.**
The `id` field, which begins with `ttkn_` in the example response, is a stable identifier for the current token value. It changes on rotation, so a new `id` for the same tunnel indicates that the token was rotated and that a previously saved token is no longer the current value.

**The script extracted the wrong string.**
A successful call returns a `BetaOrganizationTunnelToken` object with three fields. Only `tunnel_token` holds the connection token. The `id` string identifies the value, and `type` is always the literal `tunnel_token`.